Information gathering is a stage of the career exploration exercise in "AI in career planning," a lesson in Claude Academy's AI Fluency for Students course. The student asks Claude or another AI to help research five topics: careers that use skills similar to their major in different ways, emerging roles in their field of interest over the next 5-10 years, real salary progressions and job market demand in target locations, day-to-day realities of roles under consideration, and multiple paths people have taken to reach interesting positions.